**Q: Gateway credential is verified correct, yet every Claude Code request returns 401. I thought tool search was off behind an LLM gateway, so that can't be it. What else?**

Tool search is the thing to check, because that default changed. Before Claude Code v2.1.304, tool search was off behind a gateway unless you turned it on with `ENABLE_TOOL_SEARCH`. Now Claude Code sends tool search fields by default: `defer_loading` tool fields and `tool_reference` blocks, along with the `anthropic-beta` header that enables them. When `ANTHROPIC_BASE_URL` points at an LLM gateway that has the credential it expects and every request still fails with a `401`, confirm that both the gateway and its upstream accept those fields.